**Redacting a memory version from Python**

Redaction targets one memory version inside one memory store, so the request carries both IDs: POST /v1/memory_stores/{memory_store_id}/memory_versions/{memory_version_id}/redact. The response is a `BetaManagedAgentsMemoryVersion`, the same type that retrieving a version returns. A Python caller supplies the version ID first and names the store ID as a keyword. In the Anthropic Python SDK the operation is a beta method called `redact`, located on `client.beta.memory_stores.memory_versions` of the SDK client.

```python
version = client.beta.memory_stores.memory_versions.redact(
    memory_version_id, memory_store_id=memory_store_id
)
```